**The curriculum of Teaching AI Fluency**

The Claude Academy course Teaching AI Fluency organizes seven lessons into three sections that move from the individual classroom outward to the institution. All three rest on the 4D AI Fluency Framework, and the competencies that students develop under it are called the 4D competencies or the 4Ds.

"Introduction and approaches to teaching AI Fluency" opens the course with 3 lessons on scaffolding student AI Fluency through the 4D Framework. "Assessing AI Fluency" follows with 2 lessons about designing assessments and assignments that both develop and measure student AI Fluency alongside disciplinary expertise. The last 2 lessons form "AI's Impact on disciplinary content", which concerns building institutional capacity for responsible and meaningful AI integration in pedagogy, assessment, and curricula across disciplines.

Across these lessons, educators acquire several specific skills. One is choosing how to present the framework. The course offers four approaches, named linear, non-linear, focused, and loop-based, and an educator learns to select one and adapt it to the students and the context at hand.

Another skill concerns two loops, each pairing two terms. The Delegation-Diligence loop joins Delegation with Diligence, and the Description-Discernment loop joins Description with Discernment. Educators learn to teach them as connected strategic and tactical processes.

Evaluation is a third skill. To judge the 4D competencies, educators apply three kinds of assessment strategy: outcome-based, process-based, and reflection-based. They also design assignments that are authentic and iterative, so that students develop AI Fluency while the grading load stays manageable.